A developer building a checkout helper for an online clothing shop calls the Claude API directly. She wants the model to work through discount and tax arithmetic within a token allowance she picks, on a model where that option isn't marked deprecated.

Extended thinking does this: each request carries a budget, and Claude thinks against it before answering. On the Claude API's Messages API, its status is available on three models: Claude Mythos Preview, Claude Opus 4.5 and Claude Haiku 4.5. In Python:

```python
client = anthropic.Anthropic()

response = client.messages.create(
    model="claude-haiku-4-5",
    max_tokens=16000,
    thinking={"type": "enabled", "budget_tokens": 10000},
    messages=[{"role": "user", "content": "A $120 jacket is 25% off. What is the price?"}],
)
```

The budget must be at least 1,024 tokens and less than `max_tokens`. Extended thinking is a legacy feature overall, so adaptive thinking is the choice on any model that accepts both.